**Will Anthropic alert me if my self-hosted sandbox key gets stolen?**

*We run self-hosted sandboxes for Claude Managed Agents. I assumed Anthropic would notice a leaked key and tell us. Is that how it works?*

Don't count on that. Anthropic is able to spot anomalous usage patterns, but it has no way of knowing that your environment service key was actually compromised. That key, `ANTHROPIC_ENVIRONMENT_KEY`, is what lets your worker poll the environment's work queue and submit results back to sessions in Claude Managed Agents (beta). Acting on a possible leak is your job. As soon as you suspect exposure, revoke the key and generate a replacement. Suspicion is enough reason to do this immediately, so don't hold off for a confirmation from Anthropic.